**Q: Will adding a Claude Fable 5.1 advisor slow down my Claude Opus 5.5 coding agent?**

Expect added waiting, and expect it to come from the consultations. An advisor is a second model that the executor, the model carrying out the task, asks for guidance. When Anthropic paired a Claude Opus 5.5 executor with a Claude Fable 5.1 advisor on its internal agentic-coding benchmark, the latency cost was roughly one or two additional frontier-model calls for each task. Every one of those calls falls on the task's critical path, which means its duration adds to the time the task takes to finish.